A neonatal researcher worries that very small birth weights and lengths might be treated as mistakes by an automated check tuned to adults. The clinical-note-extract skill in Anthropic's anthropics/healthcare GitHub repository sets wide default plausibility ranges for patient measures, used when the schema omits `range`. Age runs 0–130 years, weight 0.3–700 kg and height 20–275 cm. These are sanity bounds, not normal ranges, so an infant weighing 0.9 kg falls inside the weight range. A value outside the bounds is, according to the skill, almost certainly a unit or transcription error, and it should be flagged, not dropped. A height written as 1.7 cm would fall below the 20 cm limit and be kept with a flag.